On a building site, a foreman called Declan finds it quicker to record a short spoken message in Slack than to type. His office manager wants to know whether Claude can take in what he said, or whether she has to write it out herself first.

The answer depends on Slack. Since the Claude Tag release of October 14, 2026, Claude reads Slack's transcript of a voice clip when Slack has one. What Claude reads is the written transcript that Slack holds for the clip, so if Declan's recording has one, his words reach Claude as text without anyone retyping them. The change is tied to that condition: Slack must have a transcript. Anthropic's Claude changelog listed it alongside the beta support for Slack Connect channels, which are channels shared with another organization.